Halfway through a brewing season, a craft brewery's recipe assistant overwrote its note on mash temperatures with figures from a failed batch. The developer wants last week's wording back and goes looking for a revert call.

Memory stores in Claude Managed Agents (beta) offer no dedicated restore endpoint. Each change to a memory leaves a memory version, an immutable snapshot with a `memver_...` ID, and a rollback is assembled from two calls. First, retrieve the version that holds the good text. Second, send its `content` through update, `POST /v1/memory_stores/{memory_store_id}/memories/{memory_id}`. In Python, with `version_id` naming the chosen snapshot:

```python
version = client.beta.memory_stores.memory_versions.retrieve(
    version_id,
    memory_store_id=store.id,
)
client.beta.memory_stores.memories.update(
    mem.id,
    memory_store_id=store.id,
    content=version.content,
)
```

This applies to a memory that is still live. A deleted one is written back with create instead, and past versions might be deleted after 30 days.